Requirements shrank for a travel agency's Claude Enterprise integration. It once removed old files and now only reads them, so its developer looks for a way to strip the delete permission from the existing credential.

No such edit exists. The scopes of a Compliance Access Key, which are its permissions on Claude's Compliance API, are immutable after creation. Nothing can be added and nothing removed. Changing scopes means replacing the key, new one first:

1. The primary owner or an organization owner opens the API settings page in claude.ai (**API** under **Organization settings**) and clicks **Create key** in the **Keys** section.
2. They select the wanted scopes, here `read:compliance_user_data` without `delete:compliance_user_data`.
3. The new secret, shown in full only once, goes into the secrets manager for the integration to use.
4. The old key is deleted.